A teacher who codes in PHP is putting together a language-practice site. His first goal is small: send one line of text to Claude and get an answer back, to prove the setup works before he builds any screens.

In the Anthropic PHP SDK, that is a single Messages request. He creates a `Client` and calls `create` on its `messages` property:

```php
use Anthropic\Messages\Model;

$client = new Client();

$message = $client->messages->create(
    maxTokens: 1024,
    messages: [['role' => 'user', 'content' => 'Hello, Claude']],
    model: Model::CLAUDE_OPUS_5_6,
);
```

Three arguments are passed, each by name. `maxTokens` is set to 1024. `messages` is an array of turns, each with a `role` and a `content` key. `model` takes a constant from `Anthropic\Messages\Model`, here the one for Claude Opus 5.6. The reply lands in `$message`. His server needs PHP 8.1.0 or higher for the SDK.